**Needing a different domain versus needing more capability**

Two needs lead to different patterns in Claude Managed Agents (beta). If security work and documentation work each call for their own system prompt and tools, send them to domain-focused agents instead of loading one agent with everything; this is specialization. If only a few subtasks are complex enough to warrant a more capable agent or model, consult one for those alone; this is escalation. Escalating to a model means giving the session an advisor, which Amazon Bedrock does not offer.